Raúl Mukherjee maintains a game studio's lore-keeping agent and wants a feed of edits to existing notes, without brand-new notes or removals. He is unsure whether renames count, or changes that the agent makes by writing files.

Every memory version in the Claude API's beta memory stores has an `operation`, and List Memory Versions filters on it. `created` is the first version in any memory's lineage. `modified` means that the memory's `content`, `path` or both were changed via update, so a rename qualifies. `deleted` records the memory's removal. Writes that an agent makes through the filesystem mount also appear as `modified`.

```bash
curl "https://api.anthropic.com/v1/memory_stores/$MEMORY_STORE_ID/memory_versions?operation=modified" \
    -H 'anthropic-version: 2026-10-21' \
    -H 'anthropic-beta: agent-memory-2026-07-22' \
    -H "Authorization: Bearer $ANTHROPIC_API_KEY"
```